**Telling clients where to sign in**

Marcus maintains a warehouse-inventory tool server in C#. He has been emailing client developers the address of his login service and the permission names to request, and he considered hand-writing a JSON endpoint for it.

The Model Context Protocol (MCP) C# SDK publishes this for him as the Protected Resource Metadata (PRM) document, which clients fetch to find the authorization servers and supported scopes. He chains `.AddMcp` after ASP.NET Core's `AddJwtBearer`:

```csharp
var issuer = "https://auth.example.com";
var mcpServerUrl = "http://localhost:3000/mcp";

builder.Services.AddAuthentication(JwtBearerDefaults.AuthenticationScheme)
.AddJwtBearer(options =>
{
    // token validation settings
})
.AddMcp(options =>
{
    options.ResourceMetadata = new()
    {
        Resource = mcpServerUrl,
        AuthorizationServers = { issuer },
        ScopesSupported = ["mcp:tools"],
    };
});
```

With the server at `http://localhost:3000/mcp`, the document appears at `/.well-known/oauth-protected-resource/mcp`. This setup uses `ModelContextProtocol.AspNetCore` 2.4.0 on .NET 10.